**Q: I thought every paid Claude plan gets Fable. I'm on my employer's Team account, my apps are up to date, and the model I want still isn't listed. Is this a bug?**

Probably not. Claude Fable 5.2, Fable 5.1, and Fable 5 are available on all paid plans, but on Team and Enterprise plans an owner of the organization controls which models are available. A Fable model can be missing simply because your organization hasn't enabled it.

You've already ruled out the other usual causes, which are being on the Free plan, running a Claude Code version below the model's minimum, or using Cowork without the latest Claude Desktop. The next step is to ask an owner whether that specific Fable model is enabled.